**Q: I reviewed our caching code and the `cache_control` markers look right. How do I know prompt caching on the Claude API is really working?**

Check the usage fields in responses, because code review is not enough to verify it. On a warmed-up agent loop, a healthy pattern looks like this:

- `cache_read_input_tokens` dominates regular `input_tokens`.
- `cache_creation_input_tokens` is roughly one turn's worth of tokens, not the whole conversation.

If the numbers look different, look for a cache-breaker, such as dynamic content above a breakpoint. Mostly unique per-request input and concurrent batch requests can also explain low reads without any breaker. Repeat the check after every change to how your prompt is assembled.